An internal engineering helper at a logistics company, built on Claude Haiku 4.5, spends half its day searching runbooks and half editing deployment scripts. The team wants stronger edits without hurting the searches.

The helper uses the beta advisor tool, through which the executor (Haiku 4.5) consults a stronger advisor model. Anthropic's alternative Haiku system prompt block targets predominantly coding workloads. A close variant gained roughly 7.5 percentage points on an internal coding benchmark but lost roughly 4 on a browse-comprehension one.

When coding is mixed with substantial lookup or retrieval, two options fit. The team can keep the standard suggested blocks, which cover call timing and how to treat advice. Alternatively, it can gate the swap on a workload-type signal it already computes. If tickets already carry an "edit" or "search" label, only edit tickets would get the alternative block.